**Do I need to look for an update subcommand to get a newer `ant`? I used the shell script originally, and one of my machines needs 2.24.0 exactly.**

For a curl installation of `ant`, Anthropic's command-line tool for the Claude API, updating means repeating the command that installed it:

```bash
curl -fsSL https://platform.claude.com/install/ant.sh | sh
```

On the machine that needs an exact release, finish the command with `sh -s` and the version number:

```bash
curl -fsSL https://platform.claude.com/install/ant.sh | sh -s 2.24.0
```

The versions to choose from are on the GitHub releases page of anthropics/anthropic-cli, at https://github.com/anthropics/anthropic-cli/releases. Run `ant --version` afterward to check the installation. The curl script works on macOS, Linux and WSL.